Anthropic-provided tools for the Claude API can be sorted by where they execute:

- **Client-side** (run by the developer's harness): bash, text editor and memory.
- **Server-side** (run on Anthropic infrastructure): code execution and web search / fetch.
- **Either side**: computer use, which can be self-hosted or Anthropic-hosted.

Computer use is the one tool in this set that appears as both client and server, while each of the others has a single fixed side.